`resumption_request_changed` can come back from a Resumable Messages (beta) resuming request on the Claude API when the order of JSON keys has shifted. A resuming request, which continues a turn with a resumption token, has to keep the keys inside `tools` and `output_config` in the order they had before. Certain JSON libraries and databases rearrange keys, so passing these two fields through one of them can trigger this result.